**Q: Our token rates differ from list price for one model. To override it on self-hosted Claude Managed Agents, must I re-enter prices for every model?**

No. Models that you omit from `pricing.models` keep their defaults, which are Anthropic's list prices as of your server's release. The setting is file only and maps a model ID to its `input` and `output` prices, in US dollars per million tokens. Put each price in quotes:

```yaml
pricing:
  models:
    acme-sonnet:
      input: "3"
      output: "15"
```

This entry prices `acme-sonnet` at $3 per million input tokens and $15 per million output tokens. The server uses its pricing settings to compute a session's cost for session budgets. A budget's amount uses a different unit, cents, so `"500"` there is $5.